Anthropic's Business Associate Agreement (BAA), when accepted by a Claude Platform on AWS organization, triggers an emailed record of acceptance sent to the address entered during account setup. Before accepting, you can enter one more address in the same domain, unless the setup address uses a public email provider. Anthropic might not email the record if any workspace has a customer-managed encryption key. In that case, download the BAA from the **HIPAA compliance** card in the Claude Console after you accept.